The setup link for your Anthropic organization in Claude Models on Google Cloud (Anthropic managed) is sent by email. You click **Activate** on the Claude page in the Google Cloud console, enter a contact email address in the Anthropic setup flow, and the link goes to that address. Should the link lead to the message "Signed in as a different account," click **Log out and continue** and proceed with the contact address you entered.